**Letting the whole channel steer an incident**

During an incident, several teammates may want to test a hypothesis, try another option or investigate as events unfold. When Claude works as a member of the channel, everyone in it is able to guide the response and act on it. The discussion and institutional knowledge remain there, and the history helps with later auditing. This way of working comes with Claude Tag, which is in public beta and currently runs in Slack.